Editing the `speed` parameter is not how speed is controlled on Microsoft Foundry, where it follows from the deployment that a request uses. A team on Claude Opus 5.5 planning its move to Claude Opus 5.6 has two paths. If standard speed is acceptable, it uses a deployment of `claude-opus-5-6`. If fast mode has to continue, the deployment to retain is `claude-opus-5-5-fast`.